OAuth 2.0, defined in RFC 6749, is the base standard behind Claude Platform OAuth, a beta service from Anthropic. It applies in three places: the authorization code flow, the token endpoint at `https://auth.claude.com/v1/oauth/token`, and error responses. Errors returned on your redirect URI, such as `access_denied` and `server_error`, are standard OAuth 2.0 errors. The exception on the redirect is `user_profile_already_linked`, which RFC 6749 doesn't define.